Homeowners using a deck-building estimator often ask a second question, such as what changes if the boards are composite. The app shows Claude's reasoning live, and its developer planned to save the displayed strings and stitch them into the previous assistant turn for the next request.

Stitching printed text together leaves something out. When the Claude API streams a thinking summary, requested with `display` set to `"summarized"` in `thinking` on a model such as `claude-opus-5-6`, the thinking block also has a signature, and the signature comes last as the block streams. Code that saves only `delta.thinking` from `thinking_delta` events and `delta.text` from `text_delta` events never captures it.

To continue the conversation, build the final message with the SDK's helper, which keeps the signature. In the Python app, the event loop inside `client.messages.stream(...)` can go on handling the live display, while the helper-built message is the one to carry into the follow-up.